**Q: What shape do MCP tool results have in the TypeScript Agent SDK? The type shows three branches.**

Expect a string or an array of content blocks; which one arrives depends on the MCP (Model Context Protocol) server. These tools have dynamic names following the pattern `mcp__<server>__<tool>`, and their result type is `McpOutput`:

```typescript
type McpOutput =
 | string
 | {
      type: string;
      [k: string]: unknown;
    }[]
 | {
      [k: string]: unknown;
    };
```

The third branch, the plain object, is an artifact of schema generation. The type also misses a case: at runtime the value may be `undefined`, even though the exported `McpOutput` doesn't include it, so check for `undefined` before reading the result.